**Still unable to log in to Claude after a OneLogin SCIM update**

Corrected emails in SCIM don't always end a Claude login problem. When someone in an Enterprise plan or Console organization that provisions through OneLogin remains locked out, leftovers from the earlier email mismatch may be involved, and clearing browser cookies before another attempt is part of the remedy. The admin should look for an unintended free organization tied to the person or a seat still held under the incorrect email, that is, a rogue free organization or a ghost account.